**The `failed` and `result` outputs of scan-plugins**

`failed` and `result` are outputs of the `scan-plugins` action in anthropics/claude-plugins-community, alongside `scanned`, which holds the full verdicts. `failed` is a JSON array of the names of plugins whose verdict is `passes:false`. `result` takes one of three values: `pass`, `fail` or `skipped`.